**I use `"disabled"` to turn off thinking on Claude Haiku 5.5. Same value for Claude Sonnet 5.5?**

No. On the Messages API, Claude Sonnet 5.5 takes `between_tools` as its `thinking.type`, and only at `high` effort or lower. This value removes up-front thinking, the reasoning before the answer or first tool call. Progress updates still arrive as thinking blocks, while a request with no tools returns only text.

In the Python SDK:

```python
client = anthropic.Anthropic()

response = client.messages.create(
    model="claude-sonnet-5-5",
    max_tokens=1024,
    thinking={"type": "between_tools"},
    messages=[{"role": "user", "content": "Name the capital of France."}],
)
```